Eight tools give Claude access to a member's giving at Daffy, a donor-advised fund. Four have names starting with "get": `get_charity`, `get_fund_balance`, `get_portfolio` and `get_statement_csv`. Two start with "list": `list_contributions` and `list_donations`. The remaining two are `search_charities` and `cancel_donation`. Together they make up the tool list of Daffy MCP, a plugin in the Claude marketplace.